**Q: What containers does `/create-docker-mcp-tunnel` leave running, and what URL does Claude hit?**

The `/create-docker-mcp-tunnel` command of the mcp-tunnels plugin builds a container stack on your machine with two core services and one optional one. The core services are mcp-proxy, Anthropic's proxy, and cloudflared, the tunnel agent. The optional service is hello-mcp, a sample FastMCP server that is included only if you have no MCP server of your own to expose yet.

Once the stack is up, Claude reaches the routed server at an address of this form:

```
https://<subdomain>.<tunnel-domain>/<path>
```

Nothing listens on a public port on your side.